**Real names allowed in commerce-agents**

Only two kinds of material escape the rule that everything in anthropics/commerce-agents is invented. CC0 category photos may be used when the neighbouring `IMAGE-CREDITS.md` lists them. Deployment and integration targets may also be named: MCP connectors in the README, and platform and SDK names in `docs/deployment.md`, the README's deploying part and the platform tests. Otherwise the fictional ACME, with its lines, is the sole company, real brands, products and people are absent, and doubtful cases call for a redesign instead of a rename. The repository's CLAUDE.md titles this policy "Fictional and original".